Someone hoping to create a new picture, a video clip, an audio track or a prompt from nothing will not get it from this Claude marketplace plugin, which produces none of those. Its work begins only once an image exists and the user hands it over for finishing. The plugin with that boundary is ZSky.